Which sites the model may visit is controlled by `ALLOWED_DOMAINS`, a comma-separated list of hosts whose default is `example.com,iana.org`. Subdomains of listed hosts are covered, and setting the variable to an empty value lets no host through. Besides http(s) pages on those hosts, only the empty tab is allowed. The code enforcing this, meant to mark where a policy belongs rather than to serve in production, is the example URL policy of the Browser Toolset Quickstart in anthropics/claude-quickstarts: `example_policy` in `run.py`, `examplePolicy` in `run.ts`.